**Q: Halfway through the launch-your-agent session I keep thinking of features that are too big for a first version. Where do those ideas go?**

They go into `NEXT-DIRECTIONS.md`, the version plan that Anthropic's launch-your-agent skill keeps in `./my-agent/`. Whenever something doesn't belong in v0, the first version of your Claude Managed Agent, it is added at that moment, at any point in the session. Each item is slotted into a numbered later version (v1, v2, …) with the exact mechanism and a doc link. Entries include write actions with approval gates, network allowlists, read-only memory, vault credentials not in hand, multiagent stages, self-hosted sandboxes, Dreams and your productized interface. The skill intends the file to read as "a sequence of planned releases, not a list of cuts".